**Two prerequisites behind blanket failures in the Safety Cases API**

Suppose the Compliance API is still switched off, or a client leaves the `anthropic-version` header out of its calls. These are the two conditions to rule out when no Safety Cases API request gets through and all of them fail the same way. The symptom to match is status 400 on every request. Turn the Compliance API on if it's off, and add `anthropic-version` to any request that lacks it.